Verisk XactRestore, a Claude marketplace plugin for natural-language estimating in Verisk's XactRestore, has seven tools for construction line items:

- `SearchConstructionLineItemsCatalog`
- `GetConstructionLineItemPricing`
- `SearchConstructionLineItemsInGroup`
- `AddConstructionLineItemsToEstimate`
- `UpdateConstructionEstimateLineItems`
- `ArchiveConstructionEstimateLineItems`
- `GetConstructionLineItemAvailableActivities`

By their names, two of them search, two retrieve information, and three change an estimate by adding, updating or archiving line items.